Opus 4.5, according to Anthropic's case study, was the core model at the heart of Sett's architecture. Sett builds playable ads, which are interactive mini-games that mobile game studios use to acquire users, and Opus 4.5 handled the two jobs that bring those ads to life: the planning and the creative coding.